A reviewer of an applicability brief, which explains how a new regulation applies to a company, may want it backed by authoritative content and by citations that can be checked. Claude Cowork can supply that grounding through one of its connectors, the links a user adds for each tool Claude should use. The one to add is CoCounsel Legal (Thomson Reuters).